A radio station's producers depend on a show-rundown plugin every morning. The developer is automating its releases and wants to schedule risky uploads for quiet hours, but does not know which uploads are the risky ones.

In a Plugins API release pipeline, the answer depends on the stage. The served version is what members get, and a pinned plugin serves a new version only when someone chooses it.

During the pipeline's setup, the plugin may not be pinned yet. In that state, members can lose the plugin after an upload if the content scan withholds it. Setup uploads are therefore the ones to schedule carefully.

At a new build, the plugin is already pinned. If the scan blocks that build's version, producers keep the served version in the meantime, and any further upload is made as the next build.